**House rules for Go services built on Claude Managed Agents**

Our services call the beta `client.Beta.Agents` and `client.Beta.Sessions` methods of Anthropic's Go SDK. An agent is the stored definition, and a session is started from it. New code follows these conventions.

1. **Reuse the agent and name its version.** `client.Beta.Agents.New` returns a reusable, versioned agent, so that call stays out of the request path. When a session has to run a specific version, it passes both values:

```go
Agent: anthropic.BetaSessionNewParamsAgentUnion{
    OfBetaManagedAgentsAgent: &anthropic.BetaManagedAgentsAgentParams{
        ID:      agent.ID,
        Version: anthropic.Int(agent.Version),
    },
},
```

   Code on Go SDK 2.16.0 or earlier writes that field as `OfBetaManagedAgentsAgents`.

2. **Put tool behavior on the agent.** The permission policy and the on/off switches for `web_fetch` and `web_search` are written in the toolset held by `Tools` in `anthropic.BetaAgentNewParams`.

3. **Put run details on the session.** `EnvironmentID`, `Title` and `AsyncTools` are fields of `anthropic.BetaSessionNewParams`.

4. **Ship an approval handler with every `auto` agent.** The `auto` permission policy requires Go SDK 1.72.0 or later and lets a tool call halt pending approval. The event loop has to be able to respond. If no human is watching the run, the response is `deny`. A handler that returns `allow` for all paused calls is rejected in review.

5. **Log a trace link that matches the key's workspace.** The format string is `https://platform.claude.com/workspaces/default/agents/sessions/%s`, completed with `session.ID`. A service whose API key sits outside the Default workspace replaces `default` with its workspace ID.